Connor, a platform engineer, hands out short-lived credentials through the company's LLM gateway. Developers tell him they restart Claude Code whenever a key gets rejected in the middle of a session.

If an `apiKeyHelper` script supplies the credential, those restarts duplicate a built-in recovery. On a `401` or `403` from the Anthropic API, whether the request went directly or via an LLM gateway, Claude Code runs the script again and retries using whatever new output it returns. These attempts may use the full retry budget, which is up to 10 retries with exponential backoff.

The exception is a script that breaks when re-run. Claude Code then displays "Your apiKeyHelper script is failing" in place of retrying with fresh output, which points Connor to his script as the thing to examine.